# Decision guide: a third-party platform or a Claude account for Claude for M365

The Claude for M365 add-ins for Excel, PowerPoint, Word, and Outlook can run through Amazon Bedrock, Google Cloud Vertex AI, Microsoft Foundry, or an LLM gateway such as LiteLLM, Portkey, or Kong. That route needs no individual Claude accounts, but the feature set differs from signing in with a Claude account. These questions show whether it fits a given group of users.

**Do they need dictation, working across apps, or icon search in PowerPoint?** None of the three is available through third-party platforms. A user who depends on one of them should ask the admin about signing in with a Claude account instead.

**Do they need connectors beyond what the admin sets up?** On a third-party platform, connectors are limited to the MCP (Model Context Protocol) servers that the admin configures. Needing more than that is another reason to raise a Claude account sign-in with the admin.

**Do they need web search or code execution?** No single answer covers every third-party deployment. Availability of both depends on where your gateway or cloud provider sends requests, so establish that destination before promising either feature.

**Will requests go through an LLM gateway?** Verify that the gateway supports Server-Sent Events (SSE) pass-through. Certain proxy configurations strip or buffer SSE connections, which keeps streaming responses from reaching the add-in. Users experience this as replies that fail or hang. It's a gateway or proxy matter to verify, separate from the features that third-party platforms don't offer.